**Design note: adopting the spring 2026 releases of the Anthropic TypeScript SDK**

**Context.** Our service uses anthropic-sdk-typescript 0.75.0 (2026-02-17), the release that added `claude-sonnet-4-6`. That version already follows 0.73.0 (2026-02-05), which added Claude Opus 4.6 and adaptive thinking, and 0.74.0 (2026-02-07), which enabled fast mode for `claude-opus-4-6`.

**What we already have on cloud platforms.** For Amazon Bedrock, `skipAuth` for bypassing local auth requirements came in 0.51.0 (2025-05-15) and better edge runtime support in 0.57.0 (2025-07-21). For Vertex, AuthClient interface support came in 0.56.0 (2025-07-03) and the global endpoint in 0.58.0 (2025-08-05).

**What the newer releases added.** Seven versions shipped between 2026-03-31 and 2026-04-09:

- 0.81.0 (2026-03-31) gave `APIError` a `.type` field for identifying the kind of error.
- 0.82.0 (2026-04-01) added structured `stop_details` to message responses and API key support in the Bedrock SDK.
- 0.83.0 (2026-04-03) added the Vertex US multi-region endpoint.
- 0.84.0 (2026-04-07) added `claude-mythos-preview`.
- 0.85.0, also dated 2026-04-07, created the Bedrock Mantle client.
- 0.86.0 (2026-04-08) added support for Claude Managed Agents.
- 0.87.0 (2026-04-09) added the advisor tool as a beta.

**Options.** Stopping at 0.82.0 gives us error kinds, stop details and Bedrock API keys. Going to 0.85.0 also covers both platform additions. Version 0.86.0 is the lowest that supports Claude Managed Agents.

**Decision.** We set 0.86.0 as the floor because we plan to build on Claude Managed Agents. Trials of the beta advisor tool will use 0.87.0 on a separate branch.